A catering platform's menu-quoting agents run on a self-hosted Managed Agents server. Last night's daily review completed and found new high-risk sessions, mail was configured, and still the manager got no alert. A colleague who received an earlier alert complains that it had nothing to click to reach the console.

These are two separate risk detection email problems.

For the missing message, an email was due, so test delivery. Send a test email, then search the server log for both of these strings:

```
risk detection email
refused some addresses
```

For the missing link, set `console.url` and apply the change. The value has to be an `https` address with only the scheme, host, and port. Otherwise the server log shows `console.url is not an https URL` or `console.url carries a path`.